`cache_read_input_tokens`, returned in Claude API responses, provides one of three signals in the quick health check for prompt caching. A value of zero means the check fails, and a nonzero value is what a healthy setup shows. The other two conditions concern how the request is built: cache breakpoints are set, and the cached prefix contains no dynamic content. All three should hold at setup and again after each model or effort change.